Two steps come in a fixed order under the Claude Managed Agents beta (`managed-agents-2026-04-01`): create the agent with `POST /v1/agents`, then start a session with `POST /v1/sessions`. Tools are defined in the first step, as the agent's top-level `tools` field, because no session can start until its agent exists. Sometimes a single run calls for a different tool list than the agent has. For that case the session can override `tools` for itself alone, by giving its `agent` field in the form called `agent_with_overrides`.